**Q: Our agent runs in a hosted sandbox, not on anyone's laptop. How is it supposed to find Agent Skills?**

It needs an alternative discovery mechanism. An agent that runs locally can scan the user's filesystem for skill directories, meaning folders that contain a `SKILL.md` file. A cloud-hosted or sandboxed agent has no access to the user's local filesystem, so it gets skills another way: through an API, from a remote registry, or as assets bundled with the agent.

There is one convenient case. If your sandboxed agent works on a cloned repository, project-level skills travel with the code and can be scanned from the repository's directory tree. User-level and organization-level skills don't exist in the sandbox, so you have to provision those from an external source.